**Worked example: one customer issue at T-Mobile, before and with MIRA**

Suppose a T-Mobile customer's transaction fails and engineers need to learn why. The search is hard because every customer interaction rests on thousands of interconnected systems, covering commerce, orders, partner integrations and provisioning. These links run deep enough that building the T-Mix plan offering meant rethinking plan and benefit configuration, order processing, and how systems work together across digital channels and stores.

**The earlier method.** T-Mobile Chief Information Officer Jeff Simon described it in Anthropic's December 17, 2026 article: "Before we started working with Claude, tracing issues through a transaction flow would commonly take hours, if not days." He continued: "They would have to manually go through logs, trace systems, transactions, but now using Claude and AI, we're able to do that in minutes."

**The method with MIRA.** MIRA is T-Mobile's AI-powered system for investigating customer issues, and its agents are powered by Claude. The failed transaction would be handled in this order:

1. MIRA agents search T-Mobile's systems and code for the root cause.
2. They find the error.
3. They write a proposed fix.
4. They send that fix to the developer who owns the code in question.
5. An engineer reviews and approves the fix before it ships.

Step five reflects a wider practice that the article reports. T-Mobile's engineers validate AI-generated code, assess proposed fixes, and decide what enters production. The company also finished security and governance reviews before widening Claude's use among its software engineering teams.